The database migration for a concert-ticketing app prints progress for several minutes. Its developer wants Claude to follow those lines live and react the moment a warning scrolls past.

The Claude API's bash tool can be used to run the migration, but it has no streaming of command output. With this tool, Claude replies with `stop_reason: "tool_use"` and a `tool_use` block naming the command. The application runs it in its own shell. Output reaches Claude only when the application returns the `tool_result` in the next request:

```json
{
  "role": "user",
  "content": [
    {
      "type": "tool_result",
      "tool_use_id": "toolu_01A09q90qw90lq917835lq9",
      "content": "Migration finished with 2 warnings"
    }
  ]
}
```

Until that request is sent, Claude has none of the printed lines. The developer should therefore plan for a reaction after the result is returned, and give the command a deadline so that a hang cannot block the session.